Code can demand more of a configuration than its validator enforces. One option may turn code off while a second option, which controls dispatch, keeps it reachable; a feature may route through a subsystem that a different option disables; a guarded path may use state that is initialized only under some other option. Collecting these requirements and comparing them with the declared ones, namely actual validation rejections and documented dependencies and exclusions, exposes inconsistent combinations. The comparison is the "declared vs required" step of the configuration interaction audit in the Claude Security plugin for Claude Code.